**Questions from a finance partner about Claude API spend reports**

*Will pulling these reports add to the bill?*
No. The Usage and Cost Analytics API on Claude Platform serves an organization's real usage and cost numbers, and a call to it reads a report without running a model, so it uses no tokens.

*Who can pull them?*
Someone holding a credential for that API. Which credential applies depends on the type of organization and the platform, and an individual account has none.

*Which request gives money instead of tokens?*
The cost endpoint does. It should cover the same date range as the matching token read from `GET /v1/organizations/analytics/usage`, with three groupings:

```
GET /v1/organizations/analytics/cost?group_by[]=model&group_by[]=cost_type&group_by[]=token_type&starting_at=<start>&ending_at=<end>
```

The total is the sum of `amount` across the rows. That field is in cents, so amounts that sum to 125000 mean $1,250.

*Can we see what prompt caching and batch processing account for?*
The `token_type` grouping breaks out the cache split in dollars. A further grouping on `service_tier` reveals the spend that already runs through batches.

*Where do web search and code execution charges appear?*
They arrive as separate rows under `cost_type`: `web_search`, `code_execution` and `session_usage` each have their own.

*Does all of this hold for a Claude Enterprise organization?*
Part of it doesn't. A Claude Enterprise organization cannot split these reports by API key, workspace or service tier, which rules out a per-key view, a per-workspace view and the batch share. If the plan is seat-based, the numbers from both `/usage` and `/cost` cover usage credits and nothing else.